Aboard a research vessel, a script sends long logs of sensor readings to Claude for written summaries. The satellite link cuts out often, and each dropout can kill a request that was still waiting on its answer. The crew's programmer has been rerunning failed calls by hand.

The Message Batches API suits this setup. Networks differ in reliability, and an ordinary long request depends on one connection staying up until the response arrives. With Message Batches, the script polls for results instead, checking back to see whether they are ready, so it does not require an uninterrupted network connection. That helps manage the risk of network trouble.

The same API is one of the two options to consider for long-running Claude API requests, particularly those over 10 minutes; the streaming Messages API is the other.